**Our nightly job died with `flag provided but not defined` right after `ant` updated. It was only a warning before, wasn't it?**

*The command passes `--auth-token`.*

It was a deprecation warning from v1.27.0 onward. In v2.0.0 of Anthropic's `ant` CLI, both `--auth-token` and `--api-key` are removed, so a command that still passes one stops with `flag provided but not defined`.

The reason is exposure: a secret given as a command-line value is visible in shell history and in process listings. For your job, set `ANTHROPIC_AUTH_TOKEN` in the environment or pipe the token into `--auth-token-stdin`. Jobs that used `--api-key` can switch to `ANTHROPIC_API_KEY`, `--api-key-stdin`, or `ant auth login`.